**Q: Our security team wants nobody calling Claude on Amazon Bedrock with long-lived API keys. Is one IAM Deny rule enough?**

You need two Deny statements in the policy. A long-term bearer token (AWS calls it an Amazon Bedrock API key) is accepted by both Bedrock endpoints, and each endpoint has a separate IAM action and condition key:

| Endpoint | Action to deny | Condition key |
| --- | --- | --- |
| `bedrock-mantle` | `bedrock-mantle:CallWithBearerToken` | `bedrock-mantle:bearerTokenType` |
| `bedrock-runtime` | `bedrock:CallWithBearerToken` | `bedrock:bearerTokenType` |

Watch the prefix in the second row: for `bedrock-runtime` it is plain `bedrock:`. An administrator writes one statement per row, with `Resource` set to `*` and a `StringEquals` condition matching `LONG_TERM`, so IAM users can't call either endpoint with a long-term token.